Tempted to push a small model as far as it goes, the maker of a bird-identification app wants Claude Haiku 5.5 at full strength for ambiguous sighting descriptions.

The top two effort levels, `xhigh` and `max`, are available on Claude Haiku 5.5, but they belong only where evals, the app's own quality tests, show a gain. At those levels, performance, cost and speed should also be compared with Claude Sonnet 5.6.

Both levels require adaptive thinking on Haiku 5.5; `thinking: {"type": "disabled"}` returns a 400 error there. Either omit `thinking` or send the adaptive type, as in this Python request:

```python
response = client.messages.create(
    model="claude-haiku-5-5",
    max_tokens=4096,
    thinking={"type": "adaptive"},
    messages=[{"role": "user", "content": "Small brown bird, pale eyebrow stripe, reed bed, April"}],
    output_config={"effort": "xhigh"},
)
```